**Q: I tried to delete a background session in `claude agents` and the row just says `worktree could not be removed (WorktreeRemove hook failed)`. Where do I see what my hook complained about?**

That bare message comes from Claude Code versions before v2.1.268. On those builds, agent view (the research-preview screen for background sessions) showed only that text or git's error, and the hook's stderr went only to the debug log, so look there.

Claude Code v2.1.268 made the refusal more informative. When git or your `WorktreeRemove` hook couldn't remove the session's worktree, the message named the cause. For a hook failure, it included how the hook ended and the start of its stderr. On v2.1.268 or later, you can read the reason in the refusal message itself.